**Compatibility brief: pointing existing tlog-tiles tooling at the Access Transparency log**

Teams that already verify C2SP tlog-tiles logs can reuse their tooling for Anthropic's Access Transparency transparency log (beta, for eligible customers). The endpoints live under `https://api.anthropic.com/v1/compliance/transparency_log/` and take a Compliance Access Key in `x-api-key` plus the `anthropic-version` header.

**Checkpoint format.** `GET /checkpoint` serves a standard C2SP signed note as `text/plain`. The values below are illustrative:

```text
axt.anthropic.com/25f6429a-3293-49bf-afed-cb312911554b
1207
C6C4HzGRqDNlbu54LWCvpDX0NcB5DRTmLcjM4u5vWUI=

— axt.anthropic.com/25f6429a-3293-49bf-afed-cb312911554b q83vATBFAiEAvL8m…(base64)…
```

The three body lines are the origin (the log's name), the decimal tree size and the base64 root hash. Below the blank line, each key that signed the checkpoint adds one line, which opens with an em dash (U+2014).

**Key format.** For a key whose `algorithm` is `ecdsa_p256_sha256`, the `verifier_key` string from `GET /keys` loads into any tlog-tiles tooling that supports ECDSA note keys. The Go module `github.com/transparency-dev/formats` is one example. The string's base64 part is the byte `0x02` and then the DER-encoded public key.

**Signature check.** After base64 decoding, the value that ends a signature line splits at byte 4. The leading 4 bytes match a `log_keys[].key_hash`, and the rest is the signature. The signed message is everything before the blank line, up to and including the body's final newline. With an ECDSA key, the signature is ASN.1 DER ECDSA P-256 over the SHA-256 of that message.

**Caching.** Review this part of any existing setup. Full hash tiles and full entry bundles are the only immutable responses, served with `Cache-Control: private, max-age=604800, immutable`. They may be cached by the requesting client alone. All responses are `private` and carry `Vary: x-api-key`, so remove any shared cache from the path to these endpoints.